**Why to pin each MCP server's tool list**

Pinning every MCP server's tool list is an extra step for some integrations that call Claude models with preserved thinking, such as Claude Sonnet 5.6. Tools are part of the prefix that the Claude Platform prefix check compares for each returned thinking block. An integration may already be append-only, changing nothing it previously sent, and still need this step before it has nothing left to change. The step applies to code that uses the MCP connector.